**Claude Tag and bot-posted alerts**

Claude Tag reads what bots and integrations post in a Slack channel as context, so it can answer from an alert when a person asks about it. To have Claude act on an integration's post, mention Claude in the channel or in that message's thread, for example by replying to the alert:

```text
@Claude triage this
```

A routine, which is work Claude does on a schedule, has Claude check the channel and post what needs attention.